An IT lead at a logistics company rolled out one company ticketing server to everyone in Claude Desktop on 3P. The next morning, developers report that the tools they had wired up in `~/.claude.json` have vanished from Code sessions, while their plugins' tools still work.

The cause is the `managedMcpServers` key, which lists the organization's managed MCP servers. Once it holds at least one entry that isn't `policy-only`, a Code session stops loading MCP servers that users define on Claude Code's side. That covers `~/.claude.json`, a project's `.mcp.json`, and `claude mcp add`.

Two groups keep loading. The managed servers do, because the app connects them and supplies them to the session itself. MCP servers bundled in plugins do as well, which explains why the plugin tools survived the rollout.